A game studio's dialogue-generation pod, running on a self-managed Kubernetes cluster, crashes on its first Claude API call. The log says only `Authentication failed`, and the developer has been adding print statements in the hope of squeezing more detail from the error.

The pod authenticates through Workload Identity Federation (WIF), which exchanges its projected service account token for an Anthropic access token. When that exchange fails, the response is an opaque `401` `authentication_error` with the message `Authentication failed`, so the reason has to be looked up elsewhere.

The deny reason appears on the authentication history page in the Claude Console, at `platform.claude.com/keys/workload-identity?tab=history`. He should open that page and read why the exchange was refused. On the Kubernetes side, the most common cause is a JWKS key mismatch, meaning that the keys Anthropic uses to validate the token's signature do not match the cluster's signing key.